**Recovering the transcript of a subagent that is no longer listed**

After a subagent disappears from the task list in Claude Code, its transcript may still be reachable; this works for some subagents, on v2.1.319 or later. Start with `/tasks` in the terminal, and if that lands you in a detail view, leave it with the key labeled `go back`. Pressing `Enter` on a subagent opens it from within the row titled **Earlier in this session**.